**The parts of Windsor.ai for E-commerce**

Windsor.ai for E-commerce is a plugin listed in the Claude marketplace. With it, a user reports on and updates stores, marketplaces and shopping feeds from Claude, working through Windsor.ai. Its listing names six platforms: Shopify, Amazon Seller Central, WooCommerce, BigCommerce, Klaviyo and Google Merchant Center.

One part of the plugin is a connector. It is named Windsor Ecommerce, and it connects to mcp.windsor.ai.

The plugin also includes eight skills, whose names fall into two groups. Three are not named for any platform:

- `ecommerce-get-started`
- `ecommerce-insights`
- `ecommerce-manage`

The other five each carry the name of a platform:

- `amazon-seller-central`
- `google-merchant-center`
- `klaviyo`
- `shopify`
- `woocommerce`

BigCommerce is the one covered platform with no skill named after it among the eight.

A further component, `ecommerce-analyst`, is described in the listing as the e-commerce analyst for Windsor.ai. It is meant for multi-step work, meaning jobs that take several stages, and the listing gives diagnosing a drop in sales as an example. Its scope spans the same six platforms as the plugin as a whole: Shopify, Amazon Seller Central, WooCommerce, BigCommerce, Klaviyo and Google Merchant Center.